**If I change my mind later, can I take back the CC0 dedication on what I submitted to the official MCP Registry?**

No. Server metadata and other data you submit to the official MCP (Model Context Protocol) Registry is dedicated to the public domain under CC0 1.0 Universal, and that dedication is perpetual, irrevocable and worldwide. You also waive any moral rights in your contributions to the fullest extent the law permits.

Check ownership before submitting. You agree that you have the legal right to make the dedication, which means you either own the copyright in the submission or have permission from the copyright owner or owners. The dedication covers the data submitted to the Registry, not packages in third-party registries that you point to.